A dictionary keyed by project ID is quietly losing money in a robotics startup's Claude cost script. The "Gripper firmware" project had no funding label until mid-month, and the script's figure for it covers only part of the month, because one row overwrote another.

In the Usage and Cost Analytics API's reports by project and project tag (beta header `analytics-usage-cost-2026-08-24`), a project can have several rows with the same `claude_project_id` and different tag values. It happens when the project's tag value was set, changed, or removed during the requested range. Every value that has usage or cost gets a separate row. Here, usage from before the label was set appears with the project's ID and no tag value, and later usage appears under the new value.

Key the dictionary by ID and tag value together, or add up the rows that share an ID to get the project's total.